**The terminal requirement of `ant beta:sessions connect`**

`ant beta:sessions connect` lets a person chat with a Claude Managed Agents session, and it works only in an interactive terminal. Where none is available, the conversation is split across two other `ant` CLI commands. `ant beta:sessions:events send` sends the message, and `ant beta:sessions:events list` reads the reply. Against a self-hosted server, these commands also need `ANTHROPIC_BASE_URL` and `ANTHROPIC_API_KEY` set, or `ant` calls the hosted service.